Wage-and-hour thresholds, exemption criteria and final-pay timing change often and differ meaningfully from state to state, according to a skill in Anthropic's employment-legal plugin. That is why the skill declines to recite rules from memory. It also treats "It depends" as a true answer that does not help, so it aims to answer for the specific jurisdiction from cited primary sources and to mark close questions for human judgment. The skill is wage-hour-qa, in the GitHub repository anthropics/claude-for-legal.